**From a local path to a `FileMetadata`**

Getting a `FileMetadata` back for a report stored on disk involves three nested pieces in the Anthropic Java SDK. The innermost is an `InputStream` opened on the path. Around it goes a field that pairs the stream with a content type. The outermost is `FileUploadParams`, handed to `client.files().upload(...)`. The middle piece, the class through which the SDK accepts files, is `MultipartField` from `com.anthropic.core`.

```java
import com.anthropic.core.MultipartField;
import com.anthropic.models.files.FileMetadata;
import com.anthropic.models.files.FileUploadParams;
import java.io.InputStream;
import java.nio.file.Files;
import java.nio.file.Paths;

FileMetadata report = client.files().upload(
    FileUploadParams.builder()
        .file(
            MultipartField.<InputStream>builder()
                .value(Files.newInputStream(Paths.get("/data/report.pdf")))
                .contentType("application/pdf")
                .build()
        )
        .build()
);
```